The Enable API Key endpoint, `POST /v1/organizations/api_keys/{api_key_id}/enable` in the Claude API's beta organization API, changes the `status` field of a disabled API key. Once the key is turned back on, its `status` is `active`, and the key object returned with HTTP 200 carries that value:

```json
"status": "active"
```

Archived keys, expired keys and disabled Admin API keys cannot be turned back on with this endpoint.